A developer with several issues to fix does not have to run them through Claude Code one after another. The issues can be worked on at once, whether they belong to different repositories or all to a single one. The tasks advance independently in separate isolated environments, and each finished task yields a separate pull request. This parallel work happens in Claude Code cloud sessions, which run remotely on GitHub repositories.